**Walk me through the async tool flow on the Messages API, step by step. My example is a tool that crawls a website for several minutes.**

Async tools launched on the Messages API on December 9, 2026. For your crawler, the sequence runs like this:

1. Declare the new wait tool in `tools`, next to your crawler tool.
2. When Claude calls the crawler, start the job and reply right away with a `tool_result` block that has `"status": "running"`.
3. Claude keeps working while the crawl continues.
4. If Claude has nothing else to do or say until a result arrives, it calls the wait tool.
5. Once the crawl finishes, send the tool's result.

Support depends on the platform and the model, so confirm both before you build on this flow.